# Design note: a skill library for a marketing team on Claude Team

**Context.** The team uses Claude on a Team plan with code execution enabled, which skills require. It wants custom skills, meaning directories with a `skill.md` file of instructions for Claude, to cover branding, client reports and campaign briefs.

**Decision 1: three skills instead of one.** Each workflow gets its own skill. Multiple focused skills compose better than one large skill.

**Decision 2: no cross-references.** A skill can't explicitly reference another skill, so the client-report skill does not point at the branding skill. The design relies on composability instead: Claude can use several skills together automatically, which lets them build on each other.

**Decision 3: model the branding skill on a known example.** The Claude Help Center's sample skill opens with this metadata:

```
name: Brand Guidelines
description: Apply Acme Corp brand guidelines to all presentations and documents
```

Its Markdown body then moves through Overview, Brand Colors, Typography, Logo Usage, When to Apply and Resources. The team keeps that outline, with When to Apply listing the outputs covered and Resources directing Claude to a resources folder of logo files and fonts.

**Decision 4: follow the open standard.** The skills follow the Agent Skills specification at agentskills.io, so that they can work across platforms that adopt the standard.

**Decision 5: distribute centrally.** Team and Enterprise plans allow a skill to be provisioned for an organization, which makes it available to all users there. All three skills will be provisioned once tested.